Stopping an accidental upload is within reach of label-based file checks (beta) in Claude Enterprise Inference hooks; stopping a member determined to evade them is not. Two practices apply to the AI security server's rule: try it on files that the organization itself labeled before depending on it, and never treat the absence of a found label as sufficient reason to allow a file. The limit comes from the Microsoft Purview sensitivity label itself, which is just text that any editor of the file can alter or delete.